**The `params` field on MCP subscription notifications (2026-07-28)**

`params` is not declared the same way on every notification in the Model Context Protocol (MCP) 2026-07-28 schema. On `notifications/prompts/list_changed` and `notifications/resources/list_changed`, it is optional and has the type `NotificationParams`. On `notifications/resources/updated` it is required and typed `ResourceUpdatedNotificationParams`, and on `notifications/subscriptions/acknowledged` it is required and typed `SubscriptionsAcknowledgedNotificationParams`.

```typescript
interface PromptListChangedNotification {
  jsonrpc: "2.0";
  method: "notifications/prompts/list_changed";
  params?: NotificationParams;
}

interface ResourceUpdatedNotification {
  jsonrpc: "2.0";
  method: "notifications/resources/updated";
  params: ResourceUpdatedNotificationParams;
}
```